**Putting a resource's contents inside an MCP tool result**

*I want my tool to hand back an actual file, URI and contents together, rather than pasting it into plain text. Does MCP have something for that, and how will it be shown?*

That is `EmbeddedResource` in the Model Context Protocol 2026-07-28 schema: the contents of a resource embedded into a prompt or a tool call result. It needs `type: "resource"` and a `resource` field. That field holds either `TextResourceContents` (`uri` plus `text`) or `BlobResourceContents` (`uri` plus a base64 `blob`). `annotations` and `_meta` are optional.

How it gets shown is not something your server decides. The client chooses how best to render embedded resources for the benefit of the LLM, the user, or both.